The browser and computer toolsets (beta) in Anthropic's Python and TypeScript SDKs list these supported models:

- `claude-fable-5-2`
- `claude-mythos-5-2`
- `claude-fable-5-1`
- `claude-mythos-5-1`
- `claude-fable-5`
- `claude-mythos-5`
- `claude-opus-5-6`
- `claude-opus-5-5`
- `claude-opus-5`
- `claude-sonnet-5-6`
- `claude-sonnet-5-5`
- `claude-sonnet-5`
- `claude-haiku-5-5`
- `claude-opus-4-8`

That is fourteen models for agents that work in a web browser or on a desktop through the toolsets.